# Glossary: Running, Idle, Ended and Open in Workflow Runs

These terms describe workflow runs in Claude Managed Agents, which is in beta (beta header `managed-agents-2026-04-01`).

**Workflow.** A program that an agent writes to run many agents and combine what they return.

**Workflow run.** One execution of a workflow, carried out by the server in the background. It is always in one of three states: running, idle or ended.

**Running.** The state in which a run begins when the agent starts it, unless the session's budget has already been reached.

**Idle.** The paused state. A run begins here if the agent starts it after the budget is reached, and a running run moves here when, for example, the budget is reached. Raising the budget or removing it sets the run going again, except when an interrupt has paused it as well.

**Ended.** The final state. Five things bring a running run to it: the workflow completes, the agent stops the run, the run fails, its lifetime passes, or the session is archived. Being idle doesn't shield a run from ending. The agent can stop a paused run, and archiving the session ends one too.

**Open.** A span between two events, separate from the three states. It begins at `workflow_run.created` and closes at `workflow_run.status_ended`. Running runs and idle runs both count as open.

**Lifetime limit.** A bound on how long a run can last, which the agent can set at the moment it starts the run. Time that the run spends waiting on your client counts toward it. The lifetime also keeps passing during a pause, which means that a run left idle can end with `timeout_error`.